A coding agent that has to work with the UI theme designer SAP Help pages, or with the SAP Design System and its SAP Fiori design tokens, has a general plugin meant for that work. The Claude plugin marketplace lists it under the name UI Theme Designer, and its page is claude.com/marketplace/plugins/ui-theme-designer.